**Q: I'm still learning how diagnosis codes are organized. Rather than searching by keyword, can I browse around with the ICD-10 connector?**

Three tools in the ICD-10 MCP connector support browsing. `icd10_chapters` lists all 21 ICD-10-CM chapters with their code ranges and is a good starting point for orientation. `icd10_category` browses codes by chapter, body system or condition type, with "diabetes" and "circulatory" as examples. `icd10_hierarchy` navigates parent-child relationships in the code tree, which helps in finding a more specific or a broader code than the one in hand. These descriptions come from the Healthcare MCP Tool Reference in the Prior Authorization Review Skill of Anthropic's anthropics/healthcare repository.